**Q: We'd rather not hold long-lived connections. What are our options for noticing pending tool calls in Claude Managed Agents sessions that have async tools?**

Webhooks can stay in your design, but they need a second channel. With async tools (`async_tools={"type": "enabled"}` at session creation), a session remains `running` while any other work can continue, so the `session.status_idled` webhook might never fire for a call that waits on your service.

A webhook-based client has two ways to close that gap. It can keep a stream open, or it can list the events of sessions whose status is `running`. Listing suits a service that avoids open connections: look through those events for tool calls that need you, and answer them there. Record each call's event ID before you start it so that no call runs twice.